Timing decides whether a Linked billing app in the Claude Platform OAuth beta can point at a domain your organization hasn't proven. In testing, the Claude Console doesn't check for proven domains until you publish. Once Anthropic is reviewing, an edit that leaves the homepage or a non-local redirect URI on an unproven domain is rejected, and no **Prove your domain** prompt appears. Hold the move until the status no longer reads **In review**.